**Q: Got "another Bundle Domain of the bundle has the same match and action". Which one, though? We have dozens.**

Read `error.details.domain_id` in the same response. It holds the ID of the existing entry that conflicts with your request, so you don't need to compare entries by hand.

That message belongs to the error code `domain_already_exists`, which the Claude Tag API (beta, Claude Enterprise organizations only) returns with status `409`. "Bundle Domain" is the message's term for a Bundle's domain entry, and the error means the Bundle already has an entry whose `match` and `action` equal yours. If you were adding an entry, use the existing one, since it has the same effect. If you were updating one, it still allows or blocks what it did before.